**Q: How do I control how much Claude Sonnet 5.6 thinks? A tutorial I found sets `budget_tokens`.**

That tutorial describes extended thinking, the manual mode of earlier models, in which you set `thinking.type` to "enabled" and supply `budget_tokens`. Extended thinking is deprecated on Claude Opus 4.6 and Claude Sonnet 4.6, and later models, Claude Sonnet 5.6 among them, do not accept it.

Sonnet 5.6 uses adaptive thinking: the model decides how much to think, and you steer that decision with the effort parameter. Adaptive thinking is always on for Claude Fable 5.2, Claude Opus 5.6 and Claude Sonnet 5.6. Claude Haiku 5.5 supports adaptive thinking as well, though it isn't listed as always on. For Sonnet 5.6, drop the token budget and adjust effort.